**Walkthrough: why a `Read` hook stays quiet for an `@` file reference in Claude Code**

A developer has a PreToolUse hook that matches `Read` and logs each file Claude opens. They type a prompt that references a file with `@`, Claude discusses the file's contents, and the log stays empty.

The hook is working as designed. PreToolUse matches on tool names, covering built-in tools such as `Read`, `Grep`, `Glob`, `Edit`, `Write`, `Bash`, `PowerShell`, `Agent`, `Workflow`, `WebFetch`, `WebSearch`, `AskUserQuestion` and `ExitPlanMode`, along with any MCP tool names. It skips `EndConversation`. By default, an `@` reference involves no tool at all. Claude Code inserts the file's contents while building the prompt, so no PreToolUse hook has anything to match.

There are two ways forward, depending on the aim.

To keep particular paths out of `@` references, the developer adds a `Read` deny rule for those paths.

To route mentioned files through Claude's file tools, the developer turns the insertion off:

```bash
export CLAUDE_CODE_DISABLE_FILE_MENTIONS=1
```

Claude now receives the mentioned paths together with a note to read them using its file tools. If Claude does read them, the matching PreToolUse hooks run and the log gets its entry.

Two conditions apply to the variable. It needs Claude Code v2.1.299 or later. It also has to be set in the shell, in user settings or in managed settings, because Claude Code ignores it in project and local settings.